`"omitted"` and `"summarized"` are values of the thinking display setting, which decides the text inside the `thinking_delta` events of a streamed Claude Messages API response. `"omitted"` sends no text and is the default on Claude 4.7 and later models and on Claude Mythos Preview. `"summarized"` sends a summary of Claude's reasoning. Its timing depends on the model: the summary either streams while Claude thinks or arrives after the reasoning ends.